A release engineer wanted developers to reach every company MCP server from Claude Code except the staging host. After deploying the policy below, he discovered someone still connected to staging on port 8443.

```json
{
  "allowedMcpServers": [
    { "serverUrl": "https://*.example.com/*" }
  ],
  "deniedMcpServers": [
    { "serverUrl": "https://staging.example.com/*" }
  ]
}
```

A server at `https://staging.example.com/api` matches both lists and is blocked, because the denylist takes precedence. A server at `https://staging.example.com:8443/api` is allowed. The denylist entry writes the hostname in full with no port, so it matches only the default `https` port, 443, while the allowlist's hostname contains a `*` and matches every port. To close the gap, he changes the denylist entry to `https://staging.example.com:*/*`, which blocks `https` servers on that host on every port, or to `*://staging.example.com:*/*` for any scheme and port.